**Q: Linux desktop. Claude Code links open in an emulator I never use. How do I pick my own?**

Set the `$TERMINAL` environment variable to the command name of the emulator you prefer.

When you open a `claude-cli://` deep link, which is a URL that starts Claude Code in a new terminal window, the Linux handler chooses an emulator in this order:

1. The `$TERMINAL` environment variable
2. `x-terminal-emulator`
3. A list of common emulators

Since `$TERMINAL` comes first, it takes priority over the other two. This fix is specific to Linux. On macOS, you instead start `claude` once in the terminal you want, and on Windows the order of terminals is fixed.